**Approval first, then one small unit**

Nothing gets built by the Code Modernization plugin's commands until a person has signed off on a phase-by-phase written plan. That plan is the brief, and the `brief` command is the gate where a human decides. To capture lessons before tackling everything else, one small unit is taken from start to finish first and what it taught is recorded. The plugin's name for that first unit is the pilot.